The settings screen of a podcast-scripting workspace has a model dropdown, and the "shorten this conversation" action should be enabled only where it will work. The developer needs an allowlist for the newer models.

That action maps to on-demand compaction, a Claude API beta (header `compact-2026-09-04`) that returns a summary when the application asks for one. In addition to four 4.x models (`claude-opus-4-6`, `claude-opus-4-7`, `claude-opus-4-8`, `claude-sonnet-4-6`), it supports:

- Opus: `claude-opus-5`, `claude-opus-5-5`, `claude-opus-5-6`
- Sonnet: `claude-sonnet-5`, `claude-sonnet-5-5`, `claude-sonnet-5-6`
- Haiku: `claude-haiku-5-5`
- Fable: `claude-fable-5`, `claude-fable-5-1`, `claude-fable-5-2`
- Mythos: `claude-mythos-5`, `claude-mythos-5-1`, `claude-mythos-5-2`, `claude-mythos-preview`

Only one Haiku model appears, `claude-haiku-5-5`. As an alternative to a hard-coded list, the app can call the Models API with the beta header and check each model's `capabilities.compaction`.